**The `/anthropic/v1/memory_stores/{memory_store_id}` path (Claude API beta)**

`/anthropic/v1/memory_stores/{memory_store_id}` is the path in the Claude API beta reference that addresses one memory store, the resource under which memories are kept. Three methods act on it. GET retrieves the store, POST updates it, and DELETE deletes it.

```
GET /anthropic/v1/memory_stores/{memory_store_id}
POST /anthropic/v1/memory_stores/{memory_store_id}
DELETE /anthropic/v1/memory_stores/{memory_store_id}
```